**`Link`, `Code`, and `Markdown` elements in Claude Code mods**

`Link` draws a link from an `href` and an optional `label`. `Code` draws a code block. `Markdown` draws text formatted the way Claude's replies are. All three are available everywhere a mod draws. `Markdown` differs from elements like `Text` in two ways: its content goes in a `text` prop and not in `children`, and it needs a `key` whenever you pass `onLinkPress`.

```javascript
const { Markdown } = $.ui.resolve(e)
Markdown({ text: '**Count:** 0' })
```